Live translation in the Claude mobile apps arranges the two languages vertically on the shared phone. The other person's language sits at the top of the screen, and the user's language is below it. Claude shows each translation on this screen and also says it aloud. The feature, meant for in-person conversations, is in beta on Pro, Max, and Ultra plans in Claude for iOS (iPhone only) and Claude for Android.